A staking operator's ledger in TRES Finance shows many small rewards combined into one aggregated entry, and its accountant wants to confirm that the individual rewards add up to that entry. The Rollup Breakdown report (API type `ROLLUP_BREAKDOWN`) expands these aggregated transactions, known as rollups. It has one raw_data tab of 46 columns with the same structure as the Transaction Ledger export, and it includes Rollup Parent TX Hash.

To verify a rollup, the accountant compares the sum of the individual transactions against the rollup entry. The TRES Finance Report Catalog also lists granular staking analysis of individual reward events and audit detail through individual transaction hashes. The report is only relevant for organizations using rollup/aggregation rules, and it is empty if no rollups are configured.